**Q: My understanding is that a significant deficiency sits below a material weakness but still needs to get in front of oversight. Does Anthropic's sox-testing skill define it that way?**

Yes, that matches its definition. The sox-testing skill in the finance plugin of Anthropic's knowledge-work-plugins repository describes a Significant Deficiency as "A deficiency (or combination) that is less severe than a material weakness but important enough to merit attention by those responsible for oversight." Note the words "or combination": several deficiencies taken together can meet the definition, as can a single one. The skill has Claude apply this category in step 6, Document Control Assessment.